**55 seconds to deliver every file of a skill**

An MCP server that serves skills to Claude as a directory connector needs to hand over all of a skill's listed files in under 55 seconds. The same holds for a custom connector in an Enterprise organization with security scanning turned on. The 55 seconds are a total for the skill, so a skill with many files shares them across every fetch. Anthropic's scan does the fetching, and the rule is the time limit for scanned skills.